A ski resort's operations assistant has a quick lift-status lookup and a slow snowpack forecast that runs in the background. One morning the lookup throws an exception, the program crashes, and a finished forecast never reaches Claude.

The assistant uses async tools on the Claude Messages API, where a slow call first gets a running result and its final output follows as a late result. In such a loop, a quick tool that fails or a slow tool that can't start should be answered with a `failed` result. In Python:

```python
try:
    content = lift_status()  # the resort's own function
    result = {"type": "tool_result", "tool_use_id": call.id, "content": content}
except Exception as error:
    result = {
        "type": "tool_result",
        "tool_use_id": call.id,
        "content": f"lift_status: {error}",
        "status": "failed",
    }
```

The error must not end the loop. If it does, the program loses Claude's response along with any late results that it was about to send.